# Questions and Answers: Skills in Claude Cowork Plugins

**What is a skill?**
In a Claude Cowork plugin, a skill is a playbook that lays out a task step by step.

**Does the user have to load it by hand?**
No. When a task matches a skill, Claude loads that skill automatically.

**What might a skill contain?**
Anthropic's Claude Cowork product guide offers a "contract review" skill as an illustration. Such a skill might give Claude three things: the clauses to flag, the team's standard fallback positions, and the way to format the redline.

**How does a skill relate to a plugin?**
A skill is one of three kinds of component that a plugin can bundle, the other two being subagents and connectors. Subagents are purpose-built assistants for specific kinds of work, and connectors are the MCP integrations the plugin depends on. The plugin wraps them into a single installable package organized around a specific job.

**Must a plugin contain all three components?**
It need not. Any combination of skills, subagents, and connectors is possible.

**Where do skills fit when a team builds its own plugin?**
They are usually the starting point, according to the guide. It says most teams begin with one skill for their most repetitive task and expand from there. A subagent is added when a job is big enough to warrant an isolated context of its own.